Research that once took days finished in hours, and better first drafts meant fewer rounds of revision. Creative and strategic staff carried less administrative load and were reported to be more satisfied with their jobs, while the company could answer more RFPs (requests for proposals). Anthropic's case study attributes these outcomes to the adoption of Claude Enterprise at TRY, Norway's largest communications group.